The Claude Agent SDK, once added to Parcha's platform, let the product adapt to each customer's unique needs on the fly without a complex workflow editor, according to Parcha CTO Miguel Rios Berrios. He said the company had always struggled to scale its customer due diligence product to capture all the unique workflows of every fintech or bank, and that this had limited the types of customers it could serve.